**Briefing: questions about connecting Revyl to Claude**

*What is Revyl Atlas?*
In the words of Revyl's Claude marketplace listing, Atlas is "your team's shared record of how your software actually behaves, built from what agents and people run on real devices." The Revyl plugin for Claude lets a user browse it.

*What does setup require?*
A Revyl account. The user signs in with that account and then picks which organization to connect.

*Is an API key involved, or software to install?*
Neither is needed. The connection works without an API key and without a local install.

*Which tools does Claude receive?*
The plugin provides six. Three have device sessions in their names: `list_device_sessions`, `start_device_session` and `stop_device_session`. The remaining three are `list_apps`, `open_revyl_workspace` and `screenshot`.

*Will Claude launch a device unprompted?*
The listing says it will not. Starting one of Revyl's live iOS or Android cloud devices uses the organization's device time, so Claude starts one only at the user's request. With a device running, Claude can capture screenshots to check a change, and it can also stop the device.